Load-testing a tool on a Model Context Protocol (MCP) server is possible from the MCP Inspector's experimental connect-once client, `mcpdo`. First open a connection, for example with `mcpdo connect my-server`, which the background daemon `mcpdod` then holds. The load test uses that connection and is started by adding a flag to the tool-calling command: `tools/call --load`.